# Troubleshooting an MCP release: who acts when something stalls

These entries cover common problems in a Model Context Protocol (MCP) release cycle, which is led by a primary and a secondary release manager selected from the project's Maintainers.

**A release manager is no longer available.** Core Maintainers can select a replacement through the ordinary nomination and vote. Maintainers may nominate themselves, and a candidate needs more than half of the Core Maintainers voting in favor. Count Lead Maintainers in that vote and leave emeritus members out.

**A change is needed after hard freeze.** Take it to the Core Maintainers, who approve any change made past that point.

**A Specification Enhancement Proposal (SEP) is waiting for a verdict.** Acceptance and rejection belong to the Core Maintainers. Their privileges include voting on SEPs and governance matters and approving breaking changes, major specification revisions and new Maintainers.

**A release manager is blocked or lacks access.** A blocked release manager can escalate the decision to the Core Maintainers, who must also see that release managers have the access and resources they need. Core Maintainers hold administrative rights on all MCP repositories and are listed in `MAINTAINERS.md`. They invite release managers to their meetings as well.

**It is unclear who owns the current release during the overlap.** Cycles overlap by two months. Throughout that window, the outgoing primary is accountable for the current release until publication. The secondary is simultaneously primary for the next cycle and plans it with the newly selected secondary.

**Issues are still open on release day.** The release managers finish the handoff notes that day, naming each outstanding issue and its owner.